Chloe has been hand-writing interfaces for the arguments that Claude Code's built-in tools receive, so that her logging dashboard compiles with proper types. Keeping them current is tedious, and one tool seems to have no fixed arguments at all.

The TypeScript Claude Agent SDK already exports these input schema types from `@anthropic-ai/claude-agent-sdk/sdk-tools` for type-safe tool interactions. They include `AgentInput`, `BashInput` and the union `ToolInputSchemas`:

```typescript
import type { AgentInput } from "@anthropic-ai/claude-agent-sdk/sdk-tools";

function label(input: AgentInput): string {
  return input.description;
}
```

The puzzling tool is `StructuredOutput`, which has no exported type there. Claude Code builds its input schema from the schema passed to `outputFormat`, so nothing fixed exists to export. For that one tool, Chloe bases her type on the schema her own application supplies to `outputFormat`.